The ralph-loop Claude Code plugin's `hooks/stop-hook.sh` takes its next prompt from the markdown body of the state file, `.claude/ralph-loop.local.md`. It uses awk to count the `---` lines that delimit the YAML frontmatter and prints everything after the second one, so the configuration fields are left out and only the prompt text remains.

```bash
PROMPT_TEXT=$(awk '/^---$/{i++; next} i>=2' "$RALPH_STATE_FILE")
```